Console Admin API keys come with no scopes to select, and each manages the Claude Console organization where it was created. A holder can call the Admin API (members, invites, workspaces, Developer API keys), the Usage and Cost Analytics API, the legacy Usage and Cost API, the Rate Limits API and the Claude Code Analytics API. The Compliance API Activity Feed works if the Compliance API was enabled before creation, and the Safety Cases API works if it was available then. By default, sensitive actions such as inviting members need an `org:admin` token.